When Claude creates or edits a document directly in Claude.ai, the capability behind it comes from Skills, Claude's packaged sets of instructions, code and resources for specific tasks. A developer who wants to generate Excel spreadsheets, PowerPoint decks or PDFs, run data analysis or automate a business workflow can learn the same mechanism from a Python notebook in the Claude Cookbook. That notebook, dated October 14, 2025, is titled "Introduction to Claude Skills."